**Equal values for the budget and `max_tokens`**

Take a Claude API extended thinking request with `budget_tokens` at 4,096 and `max_tokens` also at 4,096, with interleaving not in effect. Equal values fail, and a budget above `max_tokens` fails too. Increasing `max_tokens` past the budget solves it, and so does reducing the budget below `max_tokens`. The rejection is a 400 `invalid_request_error` whose message starts with "`max_tokens` must be greater than `thinking.budget_tokens`".